**Can I run the credit token through my string sanitizer?**

*All outbound values in our Claude API client get normalized and length-capped. I figured a token could survive light cleanup.*

Exempt it from that step. A fallback credit token, which a refusal can carry under the `fallback-credit-2026-07-01` beta, has to go back on the retry exactly as you received it. If your sanitizer changes it or the length cap cuts it off, the retry fails with a 400 `invalid_request_error`:

```text
fallback_credit_token: invalid or malformed
```

When you see that message, resend the request with the untouched token. If your pipeline no longer holds the original value, retry without the token.